**Which client attribute holds the Managed Agents methods?**

*I typed `client.` in my editor, expecting agents at the top level of the Anthropic Python client. Do I need a separate client class or package?*

Neither is needed. Claude Managed Agents is a beta feature, and the Python SDK exposes its calls beneath `client.beta` on the ordinary client:

```python
from anthropic import Anthropic

client = Anthropic()
```

Four namespaces cover a first run:

- `client.beta.agents` is for agents, which define the model, system prompt and tools.
- `client.beta.environments` is for environments, which configure where sessions run.
- `client.beta.sessions` is for sessions, each a running agent instance within an environment.
- `client.beta.sessions.events` is for sending and streaming the messages between your application and the agent.

The events namespace is nested under sessions, so streaming is `client.beta.sessions.events.stream(session.id)`.